**Q: We red-teamed our Claude product's restrictions once before release and they held. Is testing done as far as non-promptable status goes?**

Pre-launch testing is only the first round. For a non-promptable Claude offering, testing means actively trying to break the limit that your product enforces, and you repeat it whenever one of these changes:

- the model
- the prompt
- a feature

Switching models, rewording the system prompt, or changing an upload feature would each call for a fresh attempt. Record the results of every round as well. If a test reveals a gap that you're unable to fix promptly, treat the offering as promptable and meet the requirements that come with that classification.